**Installing clangd for clangd-lsp: A Platform Comparison**

The README of clangd-lsp, a Claude Code plugin built around the clangd language server, gives a different installation route for each platform. The package name changes from one system to the next, so a command that is right for one machine cannot simply be copied to another.

| Platform | Tool | Command |
|---|---|---|
| macOS | Homebrew | `brew install llvm` |
| Ubuntu/Debian | apt | `sudo apt install clangd` |
| Fedora | dnf | `sudo dnf install clang-tools-extra` |
| Arch Linux | pacman | `sudo pacman -S clang` |
| Windows | winget | `winget install LLVM.LLVM` |

Only the Ubuntu/Debian package is actually called `clangd`. Fedora users ask for `clang-tools-extra`, Arch Linux users ask for `clang`, and the macOS and Windows commands both name LLVM. All three Linux commands begin with `sudo`, while the Homebrew and winget commands do not.

Two platforms carry something extra. The macOS instructions add a second step, which puts the Homebrew LLVM binaries directory on PATH, the list of directories that the shell searches for commands:

```bash
export PATH="/opt/homebrew/opt/llvm/bin:$PATH"
```

Windows is the one platform where the README offers a choice. Instead of running winget, a user can download from the LLVM releases page at github.com/llvm/llvm-project/releases. The Linux entries each consist of a single package-manager command with no alternative listed.